A freelancer builds a site-maintenance agent for a bakery owner. The approval dialog always shows three buttons: allow once, allow from now on, and deny. He wonders whether the middle button belongs on every request.

It doesn't. In the TypeScript Agent SDK, v0.3.268 or later, the `canUseTool` permission callback can receive a boolean option named `suppressAlwaysAllowRule`. When it is `true`, the app should not offer a persistent always-allow choice for that request. The flag applies per request, so he builds the buttons each time.

```typescript
import type { CanUseTool } from "@anthropic-ai/claude-agent-sdk";

// choose is the app's own dialog
const canUseTool: CanUseTool = async (toolName, input, options) => {
  const buttons = options.suppressAlwaysAllowRule
    ? ["once", "deny"]
    : ["once", "always", "deny"];
  const picked = await choose(toolName, input, buttons);
  if (picked === "deny") return { behavior: "deny", message: "Declined." };
  return picked === "always"
    ? { behavior: "allow", updatedPermissions: options.suggestions }
    : { behavior: "allow" };
};
```